**A constant case set across hill-climb rounds**

The case set of an eval hill-climb, the loop that changes a Claude-powered app, reruns a fixed eval and compares scores, stays identical from round to round by default. The choice of budget lever does not alter this default. If the user chose fewer rounds, fewer reps or a cheaper judge model, every round still runs the full set. If the user openly agreed to trim to the discriminating cases, every round runs that same trimmed set. Quietly removing cases to fit under a spending limit is never allowed.